`client.beta.messages.create` in the Anthropic Python SDK runs both context editing strategies when `context_management["edits"]` holds one object for each, thinking first. The call needs `betas=["context-management-2025-06-27"]`, since context editing on the Claude API is in beta. Each object carries a separate `keep`: thinking block clearing counts `thinking_turns`, and tool result clearing counts `tool_uses`.

```python
client = anthropic.Anthropic()

response = client.beta.messages.create(
    model="claude-opus-5-6",
    max_tokens=16000,
    messages=[{"role": "user", "content": "Search for recent developments in AI"}],
    tools=[{"type": "web_search_20250305", "name": "web_search", "max_uses": 5}],
    betas=["context-management-2025-06-27"],
    context_management={
        "edits": [
            {
                "type": "clear_thinking_20251015",
                "keep": {"type": "thinking_turns", "value": 2},
            },
            {
                "type": "clear_tool_uses_20250919",
                "keep": {"type": "tool_uses", "value": 5},
            },
        ]
    },
)
```